**Q: I'm writing a least-privilege policy for a service that administers memory stores on Claude Platform on AWS. What's the action-to-route mapping?**

Under the `aws-external-anthropic` IAM prefix, the management actions line up like this:

| Action | Route |
| --- | --- |
| `CreateMemoryStore` | `POST /v1/memory_stores` |
| `ListMemoryStores` | `GET /v1/memory_stores` |
| `UpdateMemoryStore` | `POST /v1/memory_stores/{id}`, memory writes, version redaction |
| `ArchiveMemoryStore` | `POST /v1/memory_stores/{id}/archive` |
| `DeleteMemoryStore` | `DELETE /v1/memory_stores/{id}` |

For least privilege, look hardest at `UpdateMemoryStore`. It covers changes to the store and also creating, updating or deleting the individual memories inside it, along with redacting a memory version. Reading a particular store, its memories or its version history is authorized by `GetMemoryStore`, so add that if the service inspects contents.